**Every cost lever on our Claude API app passed a 25-case eval. Does that same evidence cover the production switch?**

It doesn't, because two different bars apply. A small project eval can settle whether one lever (a single cost change) is kept or reverted, provided you repeat trials until the decision clears the noise. A one-case swing in either direction is never grounds to keep or revert.

The production cutover is held to the published standard: around fifty cases and at least five trials per configuration. Your 25 cases were fine for the per-lever calls if the trials were repeated. Before cutting over, grow the set to about fifty cases and run each configuration five times or more.